**Annotated commands: building the gateway and creating its keys**

On Kubernetes, self-hosted Claude Managed Agents gets its egress gateway (`cma-egress`, the proxy that carries sandbox traffic to the internet) in five ordered steps: image, key material, removal of older sandboxes, server's side, sandboxes' side. The commands below cover steps one and two. They run from the top of the installed release's archive, need OpenSSL 3.0 or later, and reuse `REGISTRY`, `TAG`, and `PLATFORM` from the existing deployment. Turn off automated sync in Argo CD or a similar tool first, or it can undo changes and restart stopped workloads. Leave it off until everything runs again and its source matches the deployment.

```bash
# Step 1: image
docker buildx build --platform "$PLATFORM" -f kubernetes/egress/Dockerfile -t "$REGISTRY/cma-egress:$TAG" --push .

# Step 2a: certificate authority
(umask 077 && openssl req -x509 -newkey ec -pkeyopt ec_paramgen_curve:P-384 -pkeyopt ec_param_enc:named_curve -nodes -days 825 \
  -subj "/CN=cma-server egress gateway" \
  -addext "basicConstraints=critical,CA:TRUE,pathlen:0" \
  -addext "keyUsage=critical,keyCertSign,cRLSign" \
  -addext "subjectKeyIdentifier=hash" \
  -keyout egress-ca.key -out egress-ca.crt)
kubectl -n cma create secret tls cma-egress-ca --cert=egress-ca.crt --key=egress-ca.key
kubectl -n cma-server create configmap cma-egress-ca --from-file=ca.crt=egress-ca.crt

# Step 2b: gateway key
GATEWAY_KEY=$(openssl rand -hex 32)
printf %s "$GATEWAY_KEY" | kubectl -n cma create secret generic cma-egress-gateway-key --from-file=gateway-key=/dev/stdin
printf %s "$GATEWAY_KEY" | kubectl -n cma-server create secret generic cma-egress-gateway-key --from-file=gateway-key=/dev/stdin
unset GATEWAY_KEY
```

Step 2a makes a P-384 certificate that lasts 825 days. The `cma` namespace receives certificate and key as a TLS secret, and `cma-server` receives the certificate as a ConfigMap. Afterward, delete `egress-ca.key`: its holder can pose as any website to your sandboxes.

Step 2b generates one random value and stores it twice, so `cma-egress-gateway-key` holds the same `gateway-key` in both namespaces.

Pause before step three. Removing earlier sandboxes permanently deletes the `/workspace` files of every session, so copy what you need beforehand. The two values files, `cma-server-values.yaml` and `cma-values.yaml`, are edited in steps four and five.